**Q: The fastest setup for our Claude API service costs more. My manager will ask whether the extra spend is what made the difference. How do I show that?**

Put two results side by side. Where a latency result depends on paying more, show next to it what the changes that add no cost achieve on their own. Your manager can then see how many seconds come without extra spend and how many are bought.

Report seconds, quality and cost together for each result, as the claude-api skill's `/claude-api latency-optimize` workflow does under its ground rules. Note that "adds no cost" refers to dollars only, so those changes still need the project's eval to show that answer quality held.